**How many sessions can one Claude Code Remote Control server run at once, and can I lower that?**

By default, a server started with `claude remote-control` allows up to 32 concurrent sessions. To choose a different maximum, pass `--capacity <N>` after the subcommand:

```bash
claude remote-control --capacity 4
```

That example caps the server at four sessions at a time. The flag cannot be used with `--spawn=session`, the single-session mode that serves exactly one session and rejects additional connections. You also can't pair `--capacity` with `--continue` or `--session-id`, the flags that bring back an earlier session instead of creating a new one.